"If the organization doesn't link, wait and refresh" was the single rule on an internal wiki at a ferry-timetable chatbot company. It worked one week and failed the next, because it lumped together two different messages from the Verification Portal.

When **Refresh** on a linked cloud account doesn't link a Claude Platform organization, the wording of the message decides the next step:

| Message | Remedy |
| --- | --- |
| “No Claude Platform organization was found for this account” | If the organization was created recently, click **Refresh** again in a few minutes. |
| “The Claude Platform organization on this account is already managed under another Verification Portal profile” | Sign in as an admin of that organization, or contact Anthropic support. |

The wiki's rule covered only the first message, and only for a new organization. The team split it into two entries, each keyed to the exact text.